Planning plow routes for a whole town takes a snow-removal contractor's optimizer several minutes. The dispatcher's assistant, built on the Claude API, exposes the optimizer as a user-defined tool, one whose code the contractor's application runs. No follow-up request goes out until the routes are computed.

That wait comes from the canonical `while` loop keyed on `stop_reason`. When a response has `stop_reason: "tool_use"`, the application runs each tool and only then sends the outputs back as `tool_result` blocks.

Async tools are an optional way to handle a slow user-defined tool like this one. The application answers the call with a `tool_result` block before the optimizer finishes, then sends the computed routes later. Adopting async tools means changing the canonical loop, so the contractor's developer should plan to revise that code. An application that doesn't use them keeps the loop as it is.